**Q: We just moved to Claude Enterprise. I assume desktop extensions are locked down out of the box until I approve them?**

No, it starts the other way around. The desktop extension allowlist for Claude Desktop, available to Owners and Primary Owners on Team and Enterprise plans, is disabled by default. Until an organization Owner switches it on manually, users can access every desktop extension in the registry. If you don't want that open access, activate the allowlist first. Turning it on blocks all desktop extensions by default, and you then add only the extensions your team needs. A new organization that has never touched the setting is therefore unrestricted.